"Generated without the Learning Commons Knowledge Graph. Standards and misconceptions reflect general best practice." A footer with these words on a math lesson plan signals that no connection to the graph was available and that Claude wrote the draft from its best knowledge instead. The instruction to add it comes from the mathematics sequence of the `k12-lesson-plan-creation` skill, published in the GitHub repository anthropics/k12-teacher-skills.